# Guide, Assist and Teach Compared

A pedagogy posture, in the legal-clinic plugin of the `anthropics/claude-for-legal` repository, sets how much the plugin's skills do and how much the law student does. The supervising attorney chooses among three postures while running `/legal-clinic:build-guide`, the skill that writes a guide for one practice area. The characterizations below are the skill's own.

| Posture | What the skill does | What the student does | Character | Suited to |
|---|---|---|---|---|
| Guide (default) | Produces structure and gives feedback | Fills in substance | Balanced | The starting point for most clinics |
| Assist | Produces work product | Reviews it and learns by editing | Fastest, least pedagogical | High-volume clinics or tight deadlines |
| Teach | Produces no work product, gives Socratic feedback, and shows models only after two attempts | Drafts | Slowest, most pedagogical | Seminar-style clinics, or when learning is the primary goal |

One posture does not have to cover every kind of document. A supervisor can set it per document type, and the skill's example is teach for client letters with assist for file memos. The guide holds one default and three overrides that the skills read:

```
pedagogy_posture_default: assist | guide | teach
pedagogy_posture_client_letter: [override]
pedagogy_posture_memo: [override]
pedagogy_posture_draft: [override]
```

A supervisor may also name a document type that the skills don't currently have. In that case `build-guide` directs Claude to record the intended posture in a `pedagogy_posture_other:` block with a note, so that future skills can read it.